**Three ideas for a faster agent: where to begin**

A team has three ideas for speeding up a Claude API agent: prefetching data, running read-only tools concurrently, and dropping commentary between tool calls. Adding up three separate gains would not predict the joint result. So each idea is first compared alone with today's setup, any that didn't help is set aside, and the helpful ones are measured as a group. Had the team brought many competing ideas, or wanted to vary the model and its effort level, the better tool would be a search over configurations.